Which findings should block a merge, and which deserve only a note? A real-estate platform's build engineer faces that question while gating changes to the firm's Claude Enterprise plugin collection.

The Plugins API's marketplace validation report, returned by `validate_repository` and `validate_archive`, already separates the two. `valid` is `true` when `marketplace.json` is well-formed and `plugin_errors` is empty. Warnings never make it `false`.

`plugin_errors` has one `{name, error, error_code}` entry for each plugin that a synchronization would skip:

```json
{
  "name": "deploy-helper",
  "error": "The plugin has a top-level bin/ directory.",
  "error_code": "marketplace_sync_bin_directory_not_allowed"
}
```

`plugin_warnings` is nested one level deeper, with one `{name, warnings: [{message, error_code}]}` entry for each plugin that has warnings. The gate can fail on `valid: false`, print each skipped plugin's `error`, and post warning messages as advice. Calls need an Enterprise Admin API key with `read:plugins` or `write:plugins`.